**Q: I'm new to contributing to claude-cookbooks. I figured the link-review command would want full URLs everywhere, even when one file in the repo links to another. Is that so?**

It asks for the opposite on internal links. The "Best Practices" check in `.claude/commands/link-review.md`, the link review command in anthropics/claude-cookbooks, lists three items:

- "Links should use HTTPS where possible"
- "Internal links should use relative paths"
- "External links should be to stable, reputable sources"

An internal link is therefore expected to be written as a relative path rather than a full URL. The HTTPS item is qualified with "where possible", and the command's report format gives HTTP instead of HTTPS as its example of a link that might need attention.